**Prompt caching off versus on (Claude Sonnet 5)**

Prompt caching on the Claude API lets repeated context be read from a cache at a lower price than fresh input. Anthropic ran its 20-issue triage job on Claude Sonnet 5 with caching off and with caching on, three runs each on August 19, 2026, with `max_tokens` at 700. A session averaged $3.36 USD without caching and $0.57 USD with it, a saving of 83%.